**How much text a Claude Code hook can return**

Imagine a Claude Code hook that returns 8,000 characters in `additionalContext` and 8,000 more in `systemMessage`. Neither string is over the limit, since JSON fields are sized one at a time, and strings from other hooks on the same event aren't added to them. Had the hook printed 16,000 characters as plain stdout, the whole text would count together and exceed the limit. That limit, which also applies to `initialUserMessage`, is the hook output cap of 10,000 characters per string.